Kwame produces a weekly podcast and thinks about his chores in two groups: standing automations that he sets up and switches on, and one-off jobs that he wants carried out when he asks. He wants to know whether Claude's link to his apps has tools for both groups.

The IFTTT integration for Claude does. Among the 14 tools on its Claude marketplace listing, four work with Applets, which are IFTTT's automations:

```
search_applets
get_applet
create_applet
enable_applet
```

Two more are execution tools:

```
run_action
run_query
```

The split lines up with the listing's description, which says Claude can "execute tasks on demand" and "create or update Applets for you." Kwame's standing automations fall under the four Applet tools, and his one-off jobs under `run_action` and `run_query`.